**Troubleshooting: a file download in the Anthropic C# SDK leaves nothing on disk**

**Symptom.** The call to `client.Files.Download` completes, but no file appears in the expected folder. The code ends like this:

```csharp
var response = await client.Files.Download(parameters);
Console.WriteLine(response);
```

**Cause.** `Files.Download` is a binary-response method. Methods of this kind cover Claude API responses that shouldn't necessarily be parsed, non-JSON data being the typical case, and they return an `HttpResponse`. Nothing in the code above writes the content anywhere.

**Fix.** Obtain the content with `ReadAsStream()`, open a destination, and move the bytes with `CopyToAsync`:

```csharp
using System.IO;
using Anthropic;
using Anthropic.Models.Files;

AnthropicClient client = new();

FileDownloadParams parameters = new() { FileID = "file_011CNha8iCJcU1wXNR6q4V8w" };
var path = "/home/user/documents/report.pdf";

using var response = await client.Files.Download(parameters);
using var contentStream = await response.ReadAsStream();
using var fileStream = File.Open(path, FileMode.Create);
await contentStream.CopyToAsync(fileStream);
```

The destination does not have to be a file. Any .NET `Stream` can be passed to `CopyToAsync` in place of `fileStream`.

**Related mix-up.** Binary responses and raw responses are separate features. A binary response is what certain methods return by design. A raw response is something you ask for, by prefixing an HTTP method call on a client or service with `WithRawResponse`, when you want the headers, the status code or the raw body of that call:

```csharp
var response = await client.WithRawResponse.Messages.Create(parameters);
var statusCode = response.StatusCode;
var headers = response.Headers;
```

Here `parameters` is a `MessageCreateParams`, and `response.RawMessage` holds the raw `HttpResponseMessage`.